**Add first, remove later: changing permitted SSH hosts in Claude Desktop**

Suppose that a Claude Desktop deployment needs one permitted SSH host entry exchanged for another, and the configuration reaches devices from the admin console or a bootstrap server. The order is new entry, then an app restart on users' devices, and only then removal of the old entry. Both entries sit in the list in the meantime. The list in question is `sshHostAllowlist`. A one-step swap is an alternative from version 20.24353.0 onward, as long as no other restart-requiring change goes out alongside it.